Imagine a support workflow that begins on Claude Sonnet 5.6 and escalates hard cases to an Opus model. If the escalation goes to Claude Opus 5.6, the earlier reasoning survives the move; the same holds when the starting model is Claude Fable 5.2, Claude Mythos 5.2, or Claude Opus 5.5. Escalating to Claude Opus 5.5 is different, because that model is unable to read what Claude Sonnet 5.6, Claude Fable 5.2, or Claude Mythos 5.2 left behind. The units being read in each case are thinking blocks.